Noise-floor remedies in `/claude-api hillclimb` number three: more reps, more cases, or a finer-grained metric. They apply when an eval's noise floor, the paired-difference confidence-interval half-width on the target metric, is too large for the desired improvement in a Claude-powered app to show. The baseline run already supplies the numbers that expose the problem. For that reason the workflow raises it and offers the remedies before the loop starts, and does not leave it to surface after five rounds.